**To save the fallback model confusion, our harness deletes the primary Claude model's thinking blocks on failover. Good hygiene, right?**

It does harm and buys nothing. The Claude API already leaves out any thinking block that the current model cannot read, so the fallback never sees them anyway. Deleting them yourself, or rebuilding `messages` from a record of what each model was shown, removes reasoning that the primary model could have used again. Once the conversation returns to it, that reasoning is gone permanently.

The deletion also counts as a history edit, so it registers as an ordinary prefix break (a mismatch between replayed thinking and the conversation before it). The diff shows the removed blocks, and the pattern is `predecessor_missing` if they came from the middle. Stop stripping and resend the full history.